After blocking reads of all home directories, a build maintainer notices that npm's log folder can no longer be written inside the sandbox, although it worked earlier without his ever listing it.

Anthropic Sandbox Runtime (srt) denies writes by default, yet a few paths are writable without being listed: the child process's stdio, `/tmp/claude`, and, as a convenience, `~/.npm/_logs` and `~/.claude/debug`. The two home directories are conditional. srt drops them when a `denyRead` entry covers them, and keeps them when an `allowRead` entry beneath that deny re-opens them. His deny of `/home` covered both. To have them writable under a home read-deny, he lists them in `allowWrite`:

```json
{
  "filesystem": {
    "denyRead": ["/home"],
    "allowRead": ["."],
    "allowWrite": [".", "~/.npm/_logs", "~/.claude/debug"]
  }
}
```